Nothing has to be installed on employees' devices for an Enterprise organization to enforce policy on prompts sent to Claude. The reason is where the check takes place: within Claude's infrastructure, where Claude passes each prompt to the organization's server and waits for allow or deny. This device-independent approach is how inference hooks works on Enterprise plans.